This result came from `claude-opus-5-6` after it read a sales email in which John Smith asked for a demo and showed interest in the Enterprise plan:

```json
{"name": "John Smith", "email": "john@example.com", "plan_interest": "Enterprise", "demo_requested": true}
```

Its shape was set by the schema below, in which every property is listed under `required` and `additionalProperties` is `false`. Note that `demo_requested` is a boolean while the other three values are strings. Supplying such a schema in `output_config.format` of a Claude API request is how JSON outputs are used.

```json
{"type": "object", "properties": {"name": {"type": "string"}, "email": {"type": "string"}, "plan_interest": {"type": "string"}, "demo_requested": {"type": "boolean"}}, "required": ["name", "email", "plan_interest", "demo_requested"], "additionalProperties": false}
```